`Anthropic.Models.AnthropicEnforcedSpendLimitReachedException` is the Claude C# SDK's class for the spend-cap error code. Its namespace differs from `Anthropic.Exceptions`, where the status classes live. Every error code has such a class; the equivalents are `anthropic.EnforcedSpendLimitReachedError` in Python and `Anthropic.EnforcedSpendLimitReachedError` in TypeScript. The general 429 class (`AnthropicRateLimitException`, or `RateLimitError` in the other two) also catches it, so the narrower class goes first.

```csharp
try { await SendAsync(); } // your method
catch (Anthropic.Models.AnthropicEnforcedSpendLimitReachedException) { }
catch (AnthropicRateLimitException) { }
```